A research-archiving agent should save its findings to Notion, yet its requests fail. The developer is puzzled, having already put the host on the key's allow list in the Claude Managed Agents vault:

```json
"networking": {
  "type": "limited",
  "allowed_hosts": ["api.notion.com"]
}
```

That block belongs to an `environment_variable` credential, whose placeholder is swapped for the real secret when a request leaves the sandbox. It controls which requests use the secret. It doesn't control which requests are allowed out.

Reachability is decided by a second layer, the environment that the session runs in. The environment's networking must be `unrestricted`, or the host must appear in the environment's own `allowed_hosts`. Both layers are required, and a domain missing from either one makes the secret-substituted request fail. Here the environment uses `limited` networking without Notion listed, so the fix is to add `api.notion.com` to the environment's `allowed_hosts` as well.